Before designing an agent whose toolset blocks certain sites, a developer should check where the agent will run. On Microsoft Foundry or Claude Models on Google Cloud (Google managed), domain filtering for `web_search` and `web_fetch` is listed for the Messages API alone. Putting `allowed_domains` or `blocked_domains` on an agent toolset is listed for the Claude API, Claude Platform on AWS, and Claude Models on Google Cloud (Anthropic managed). That route is Managed Agents, in Beta and open to all models.